**Q: All our engineers run Claude Code through Amazon Bedrock, so I figured Code Review on our GitHub pull requests comes along with that. Does it?**

No, using Claude Code through Bedrock doesn't satisfy the plan requirement. Code Review, the feature in which Claude reviews GitHub pull requests, requires a Claude organization on a Team or Enterprise plan. The requirement holds even if your developers use Claude Code through Amazon Bedrock, Google Cloud's Agent Platform, or Microsoft Foundry.

With such an organization in place, an Owner or Claude Ship admin can turn Code Review on. The reviews themselves run on Anthropic infrastructure.